**`https://ai.azure.com/.default` and the Claude Office add-in**

`https://ai.azure.com/.default` is the Foundry scope used in Microsoft's SDK and managed-identity documentation. A Foundry resource accepts that audience as well as `cognitiveservices.azure.com`. The `ai.azure.com` scope, however, belongs to the credential-based SDK flow (`DefaultAzureCredential`, `az login`, service principal), which doesn't use an app-registration delegated permission. It is therefore not the scope to pick for the Claude Office add-in, whose per-user sign-in should use `cognitiveservices.azure.com/.default`.